**Grounding a proposal in real code and publishing it for review**

For a design proposal to describe the real system, Claude needs to see the code and the earlier architecture decision records (ADRs). In Claude Cowork, that reading happens through the GitHub connector. A separate need is fetching the RFC (design proposal) template and getting the draft into a design-review database. Teams that keep those in Notion can add the Notion connector, which the design-doc workflow treats as optional.